An SEO audit tool crawls a customer's site for minutes and reports batches of broken links along the way. Its agent uses async tools on the Claude Messages API, so the crawl call has a `"running"` result, and each batch can go to Claude as a progress update: new output for a call that hasn't finished.

Sometimes the loop skips an update. The developer's first draft then discards the batch and calls the API anyway. Both halves are wrong. When an async tool loop skips a progress update, it keeps that update's output and sends no request. The application, not the API, tracks running calls and sends their results, so a discarded batch never reaches Claude. Anthropic's sample Python loop has no progress updates, and this rule belongs to the change made in `add_results`, the function that puts results into `messages`.